Dmitri runs purchasing for a small print studio. His copy of the Claude Agent SDK email agent demo spots shipping emails automatically, and he wants a delivery timeline to come from that detection, without anyone clicking a button first.

The detection code is a listener. In the undated UI State and Components Specification proposed for the demo, listeners as well as actions can return component instances, which are references to a component and the persistent UI state it displays. The TypeScript type is:

```typescript
interface ListenerResult {
  executed: boolean;
  reason: string;
  actions?: string[];
  components?: ComponentInstance[]; // NEW
}
```

Dmitri's listener must always supply `executed` and `reason`. The `actions` string array is optional. To return the timeline, he would add an entry to the new optional `components` array with an `instanceId`, a `componentId` and the `stateId` `"package_tracker"`. The proposal's implementation checklist is unchecked, so this field is part of a plan.